The new project's `mcp-proxy` log is the evidence used to test a no-gap change to a Claude Enterprise MCP tunnel on Docker Compose, where a second Compose project runs beside the first. With the shell variable `NEW` holding the second project's name, read the log like this:

```bash
docker compose -p "${NEW:?}" logs mcp-proxy
```

Make tool calls from Claude until the output has a `request completed` entry whose status is `200` or `202`. The first project may be stopped only if none of those calls failed. After a failure, remove the new project and undo or correct the edit immediately.